**Q: My understanding is that a demand letter simply asserting a claim often doesn't need "without prejudice" on it. Does the claude-for-legal demand skill take the same view?**

Yes, with a caveat. According to the `demand-draft` skill in Anthropic's litigation-legal plugin, settlement communications need a "without prejudice" or "without prejudice save as to costs" marking, while assertions of claim often don't. The word is "often", so the skill does not treat it as a fixed rule. It adds that jurisdiction matters and says to ask if unsure. Marking is one of four matter-level posture questions, with tone, response window and signer, that the skill has Claude confirm with the user before the pre-draft checklist.